**How do I tell which Claude Code mod failed, and why?**

Claude Code writes a single line when a mod's hook fails, whether it threw, timed out, or returned a result of the wrong shape. The line gives three things: the mod, the event, and the reason. For example:

```
my-mod: tool.call hook skipped: threw Error: boom
```

Here `my-mod` is the mod, `tool.call` is the event its hook was handling, and `threw Error: boom` is the reason. The failure doesn't break the session, so this line is what to look for. It isn't always in the same place, because where you read it depends on the session.